**Claude API rejects my JSON schema with a 400**

*This schema works in my usual validator, so I assumed Claude would accept any valid JSON Schema. I get a 400. Should I just retry?*

Edit the schema instead. Claude structured outputs don't support every schema feature, and a 400 error here means the API rejected what you sent. Take out the unsupported features, and remove any nonstandard keyword that the error message names.

You may not need to do it all by hand: most SDK helpers can transform a schema that uses unsupported constraints. Retrying later is the remedy for a different case, the 429 or 529 errors that the API can return while compiling a JSON output schema.